Revoking a widget's access can cost you the counts and lists you put into it. That holds for any Claude-made Android home screen widget (beta; Pro, Max, and Ultra plans) that draws on a connected app or on data from a scheduled task, and it's why the Claude app asks before going ahead. The control is found by opening the widget's page, tapping the top menu, choosing "Permissions," and turning off the switch.